Larger batch sizes have one possible benefit and one possible drawback in content moderation with Claude, where a batch is a set of user messages assessed together in one prompt. The benefit is cost, which can fall as more messages share a request. The drawback is quality, which might decrease slightly. Neither effect is certain or fixed in size, and the optimal number of messages per batch depends on the application's specific needs. Finding that number might require some experimentation.